**Removing former members from Claude for Government usage figures**

A report can skip people who have since been deactivated or moved to a different organization. Expect lower totals when doing this, because their usage is dropped from the results. The option can't be used alone: the request has to group rows by member with `group_by[]=actor`. In the Claude for Government Analytics API, which is in beta, the parameter is `exclude_deleted_users`, given the value `true`.

```
group_by[]=actor&exclude_deleted_users=true
```